**The request path through an MCP tunnel and its three failure classes**

A tunnel stack is the set of components that the Anthropic Helm chart installs on a Kubernetes cluster as a single Deployment and attaches to a tunnel. Behind it sit the upstream MCP servers, which the cluster reaches at the addresses configured under `gateway.config.routes`. On Claude Platform this feature, MCP tunnels, is a research preview that developers must request access to try.

A developer uses a tunneled server in one of two places: attached to a Managed Agent, or attached to the Messages API. The same two surfaces provide the end-to-end test of a new deployment, since a Managed Agent session or a Messages API request reaches `https://<route>.<your-tunnel-domain>/<path>` from Anthropic's side.

When that test fails, Anthropic's troubleshooting documentation for MCP tunnels helps diagnose problems of connectivity, of TLS, and of routing. Each area has related settings in a Helm deployment.

*Connectivity.* The cluster needs outbound access to `api.anthropic.com` on 443 TCP and to the tunnel edge on 7844, over both TCP and UDP. The upstream servers must be running and reachable from the cluster.

*TLS.* The proxy's server certificate expires. With programmatic access (authentication through Workload Identity Federation), a daily CronJob renews it once it is within `serverCert.renewBefore` of expiry, 30 days by default. Operators remain responsible for monitoring expiry and confirming that renewal completes. The chart always sets `tls.cert_file` and `tls.key_file`, so placing them in `gateway.config` has no effect.

*Routing.* The `<route>` label in the URL is a key from `gateway.config.routes`. Upgrading with `--reuse-values` can silently fail to remove deleted routes, so a complete `values.yaml` should be maintained instead.